The redesigned Claude Code desktop app, released April 14, 2026, has new keyboard shortcuts and a new usage button. The shortcuts cover session switching, spawning and navigation, and pressing ⌘ + / (or Ctrl + /) shows the full list. The usage button displays two things at a glance: the context window and the session usage.